**I assumed Onfire's Account Intelligence Graph was built only from outside data that Onfire collects. Is that right?**

No, outside data is only one of its two inputs. According to Onfire's listing on the Claude marketplace, the Account Intelligence Graph blends a customer's first-party data, meaning records the customer already holds such as CRM data and trial signups, with Onfire's proprietary external data. Onfire says the combined data is refined by AI to surface ICP-fit accounts, which are accounts that match an ideal customer profile, and high-intent buyers. Onfire is a revenue-intelligence platform aimed at go-to-market work with technical buyers, and its connector brings this intelligence into Claude.